The operations director of a small manufacturer has no law degree but handles vendor disputes. With a finished draft in hand, he tells Claude to record the letter as sent, and Claude asks him a question first.

The pause comes from the `/demand-draft` skill in Anthropic's litigation-legal plugin, part of the claude-for-legal GitHub repository. Before sending, the skill has Claude read `## Who's using this` in the plugin's `CLAUDE.md` config file. If the role there is Non-lawyer, Claude gives this warning: "Sending this demand letter has legal consequences — it creates a record, can trigger statutes and counterclaims, and may waive privileges or constitute admissions. Have you reviewed this with an attorney?"

The skill tells Claude not to mark the letter as sent, and not to execute the checklist's send mechanics, without an explicit yes. If he answers no, Claude prepares a brief for him to bring to an attorney.